Claude Managed Agents (beta) supports twenty models, listed here by family.

- Fable: `claude-fable-5-2`, `claude-fable-5-1`, `claude-fable-5`
- Mythos: `claude-mythos-5-2`, `claude-mythos-5-1`, `claude-mythos-5`, `claude-mythos-preview`
- Opus: `claude-opus-5-6`, `claude-opus-5-5`, `claude-opus-5`, `claude-opus-4-8`, `claude-opus-4-7`, `claude-opus-4-6`, `claude-opus-4-5-20251101`
- Sonnet: `claude-sonnet-5-6`, `claude-sonnet-5-5`, `claude-sonnet-5`, `claude-sonnet-4-6`
- Haiku: `claude-haiku-5-5`, `claude-haiku-4-5-20251001`

Two of these identifiers, one Opus and one Haiku, end in a date suffix.